A pottery studio's booking chat has several web workers, and the developer plans to let any worker push a customer's sentence into any conversation, even two at once. That plan doesn't fit `run_turn(text)`, the entry point of the Python reference client for Claude Managed Agents sessions created with async tools. The function is meant for one turn at a time, and only on a session that the same process created.

It works in three steps. It adds earlier idle events to `seen`, the set of handled event IDs, so that a previous turn's idle doesn't end this one. It sends the message. Then it reads the event stream until the turn is over.

```python
message = {"type": "user.message", "content": [{"type": "text", "text": text}]}
for event in client.beta.sessions.events.list(session.id, types=["session.status_idle"]):
    seen.add(event.id)
client.beta.sessions.events.send(session.id, events=[message])
# then read client.beta.sessions.events.stream(session.id) until the turn ends
```